**The document block on the Claude API**

A document block is a content block with `type` set to `"document"`, and it carries a PDF to Claude. Its `source` accepts the PDF as base64 text, by URL or by a file ID from the Files API. The base64 form also needs `media_type` set to `application/pdf`. In this Python block, `pdf_data` holds the PDF encoded as base64:

```python
{
    "type": "document",
    "source": {
        "type": "base64",
        "media_type": "application/pdf",
        "data": pdf_data,
    },
}
```